A backend developer at a logistics firm is tired of switching between his code editor and a browser tab every time he needs to adjust who sees a new route-planning screen. His team keeps its switches and tests in GrowthBook. The GrowthBook Skills plugin in the Claude plugin marketplace addresses this. According to its listing, its skills connect directly to the GrowthBook REST API, so users can manage the feature flag and experimentation lifecycle without leaving the editor. The listed coverage includes flag creation, targeting, rollouts, experiment design, dependency auditing and stale flag cleanup, all through natural-language commands. A feature flag is a switch that controls whether code is active for given users. Once he has run `/growthbook:gb-setup` to store his API credentials, he can describe the change he wants in plain words from inside the editor.